**`migration/cost-log.tsv` in the Claude Code Migration Kit**

`migration/cost-log.tsv` is the log to which the feasibility prompt (00) of Anthropic's Claude Code Migration Kit appends one timestamped line. If the file is absent, Claude creates it with this header, where `\t` marks a tab:

```
step\ttimestamp\twall_clock_min\ttokens\tsubagents\tmodel
```

Rows are plain tab-separated values with no `key=` prefixes. Real values are used where available and `unknown` where not. A valid row looks like this, with the step number and values varying but the format fixed:

```
3	2026-06-11T14:02Z	21	2035336	35	claude-sonnet-4-6
```